**Exercise with solutions: predicting a self-hosted Claude Managed Agents server's connections**

A team runs the self-hosted Claude Managed Agents server with a database and the Claude API as its inference provider (the service that answers model calls). It allows one MCP server and one Git host, stores one `mcp_oauth` vault credential, and has turned on web fetch. It has configured no other services. For each host, decide whether the server should connect to it.

1. The allowed Git host.
2. A public website that the agent read with web fetch.
3. The token endpoint for the `mcp_oauth` credential, whose host is missing from `mcp.allowed_hostnames`.
4. The company's OpenTelemetry collector.
5. The allowed MCP server.

**Solutions**

1. Yes. The server connects to allowed Git hosts for the repositories that sessions use.
2. No. The inference provider runs web fetch and web search where it offers them, and the server makes no connection for either.
3. No. The server reaches such an endpoint only if its host is in `mcp.allowed_hostnames`. The same condition covers token endpoints named by OAuth authorization servers listed for workload authorization grants.
4. No. A collector is contacted only when configured, as are single sign-on identity providers, a secret manager or key management service, and the services that issue the server's credential for it.
5. Yes. Allowed MCP servers are destinations, together with the database and the inference provider.

**Checking the prediction.** Write down the hosts that the deployment uses for each destination, then search the egress proxy or firewall log for any other host contacted by the server.